Operating system changes a few details when setting up a local MCP tunnel with the Claude Platform quickstart (research preview). On macOS and Linux, files come from `cat` heredocs such as `cat > data/tls.ext <<EOF`, the certificate signing request lands in `/tmp/server.csr`, and `chmod 644 data/tls.key` is the last certificate command. In Windows PowerShell the request goes to `data/server.csr`, and files like `data/tls.ext` and `hello_server.py` are produced by piping here-strings to `Set-Content -NoNewline -Encoding ascii`.